As a technique for legal summarization, fine-tuning trains Claude on a custom dataset built around your particular summarization needs. The aim is for Claude to adapt to your use case, whether that is due diligence, contract analysis or litigation discovery. It belongs to the advanced strategies that go beyond standard prompt engineering and might help in complex scenarios. Availability is limited: for now, Amazon Bedrock is the only way to fine-tune Claude.